The owner of a small management firm wears four hats in a single morning. She follows up on a vacant unit, chases a repair, checks the books and writes to residents. All of it happens in AppFolio, and she wants to know which of these areas Claude can act in.

The AppFolio Realm-X connector, listed in the Claude marketplace, addresses that question in its description. According to the listing, the connector lets users "drive actions across leasing, maintenance, accounting, and communications." Those four areas line up with her morning: the vacancy is leasing, the repair is maintenance, the books are accounting, and the messages are communications.

The listing describes taking action in AppFolio as well as analyzing data. It also sets a condition on that action: her AppFolio user permissions securely govern all activity. She can connect it through "Add to Claude" on the marketplace page.